A single `echo` route is enough to test a Helm install of Claude Platform MCP tunnels (research preview) when you have no MCP server of your own:

```yaml
gateway:
  config:
    routes:
      echo: http://hello-mcp:9000
```

The address belongs to a Kubernetes Service in front of a small Python server with one `hello` tool:

```python
from mcp.server import MCPServer

mcp = MCPServer("hello-server")


@mcp.tool()
def hello(name: str = "world") -> str:
    """Say hello to someone."""
    return f"Hello, {name}!"


if __name__ == "__main__":
    mcp.run(transport="streamable-http", host="0.0.0.0", port=9000, stateless_http=True)
```

Both the Deployment and the Service of this sample are named `hello-mcp`.